There is no fallback into Anthropic-managed storage when your S3 bucket can't be written to. Retries continue only for a limited time, and anything still undelivered gets deleted by Anthropic: as early as about a day after the request on platforms other than Claude Platform, and about 72 hours after it on Claude Platform itself. For that reason, your Anthropic account team should hear about a failure the moment you spot it. These rules govern Sealed Safety Data, the encrypted prompts, responses, and model reasoning of Enterprise Frontier Safeguards (beta), on Amazon S3.